A museum curator, Lena, sees that tasks carried over to her new computer are missing the catalog drafts they produced. She is ready to start deleting the broken copies, but one step comes before that.

In Claude Desktop on third-party (3P), recovering attached or output files that an earlier export left out of chats or tasks begins with updating both devices to Claude Desktop 6.6395.0 or later. Lena then exports again on the old device and picks a date range that covers the sessions missing files.

She reads the export's last screen carefully. If it lists items she needs, she stops and resolves that first. On Windows, for example, she closes other programs and exports again, since the export can leave out a file that another program has open. If the items are still listed, her administrator can copy her data.